**Autocomplete offers me `ThinkingConfigAdaptive` and `ThinkingConfigEnabled`. How do I choose between them?**

Go by the generation of the Claude model you are calling. For Claude 4.6+ models, the recommended choice in the Anthropic C# SDK is `ThinkingConfigAdaptive`, which lets Claude work out dynamically when to think and how much.

Models older than 4.6 use `ThinkingConfigEnabled` with a fixed token allowance:

```csharp
MaxTokens = 16000,
Thinking = new ThinkingConfigEnabled { BudgetTokens = 4096 },
```

`BudgetTokens` has two limits: it must be at least 1024, and it must be smaller than `MaxTokens`. Keep that form away from newer models. It is deprecated on Opus 4.6 and Sonnet 4.6, and Fable / Mythos 5/5.1/5.2, Opus 4.7+ and Sonnet 5+ return a 400 for it.